A finding in an eval audit does three things and then stops. It says what was observed in the eval (the scored cases used to compare Claude prompts, models or configurations), explains why that might matter, and proposes one concrete change. The choice stays with the eval's owner. Wording such as "you might consider..." or "something worth looking at is..." suits this role better than the verdict "this is wrong."